A moving company's box-count estimator reads two numbers from a settings file: how many tokens Claude may spend reasoning, and the token cap for the request. Staff can edit both, and the Java developer wants to validate them at startup. The service runs on a Claude model older than 4.6.

Those older models enable thinking with a fixed budget, `ThinkingConfigEnabled.builder().budgetTokens(N)` in the Claude API Java SDK. Two rules bound N: it is at least 1024, and it is strictly less than `maxTokens`. With `maxTokens` at 8000, a budget of 1024 or 7999 is valid, while 1000 and 8000 are not.

```java
MessageCreateParams params = MessageCreateParams.builder()
    .model(olderModelId)
    .maxTokens(8000L)
    .thinking(ThinkingConfigEnabled.builder().budgetTokens(3000).build())
    .addUserMessage("Boxes needed for a two-bedroom flat?")
    .build();
```

The budget is deprecated on Opus 4.6 and Sonnet 4.6, and returns a 400 on Fable / Mythos 5/5.1/5.2, Opus 4.7+ and Sonnet 5+.